"Building effective human-agent teams," published by Anthropic on June 24, 2026, illustrates the value of a north star, meaning an ambitious goal that guides a team's choice of work, with the case of an internal tools team. That team's north star was to "make product onboarding more helpful." One of its agents proactively recommended copy revisions to the error messages in the onboarding flow. According to the article, those changes measurably increased onboarding success the following week.